**`ttlMs` in MCP SEP-2549**

`ttlMs` is the time-to-live field, counted in milliseconds, that the Model Context Protocol (MCP) proposal SEP-2549, "TTL for List Results", adds to cacheable results. The proposal was created on 2026-04-09 and has Final status. It makes the field mandatory for servers: they MUST provide `ttlMs` on the results of `tools/list`, `prompts/list`, `resources/list`, `resources/read` and `resources/templates/list`. The value tells a client how long it may treat the response as fresh before fetching it again. SEP-2549 is preserved as a record of the accepted design, and the current MCP specification holds the authoritative requirements.